The beta header `output-300k-2026-03-24` raises the output ceiling to 300k tokens on the Message Batches API.

```
output-300k-2026-03-24
```

Nine models support it. Five are Opus versions: Claude Opus 5.5, Claude Opus 5, Claude Opus 4.8, Claude Opus 4.7 and Claude Opus 4.6. Three are Sonnet versions: Claude Sonnet 5.5, Claude Sonnet 5 and Claude Sonnet 4.6. The ninth is Claude Haiku 5.5. Claude Opus 4.5 is not among the supported models.